The Jitter connector in the Claude marketplace, which brings Claude into files on the Jitter motion design platform, publishes a list of its tools. That list includes `applyConf`, `searchConf`, `searchConfBatch`, `getEditorApiReference` and `screenshotNode`. These five names are written in camel case, while several other tools on the same list, such as `create_file`, use underscores.